"Workflow yml file" is a heading in the bug report template of the anthropics/claude-code-action GitHub repository, kept at `.github/ISSUE_TEMPLATE/bug_report.md`. The text under it reads: "If it's not sensitive, consider including a paste of your full Claude workflow.yml file." The wording makes the paste a suggestion, and it applies only on the condition that the file is not sensitive.